Luis teaches secondary school biology and is putting together his first automation, one that collects homework submissions. He knows what it should do but has no idea which building blocks the automation tool offers or which ones suit his task.

He is working in n8n, where the pieces he is asking about are nodes. The n8n plugin for Claude, listed in the Claude marketplace, includes three tools for working with them. `search_nodes` searches for nodes, `get_node_types` retrieves node types, and `get_suggested_nodes` returns suggested nodes. For someone in Luis's position, `search_nodes` fits when he has something in mind to look for, and `get_suggested_nodes` fits when he wants suggestions. These tools sit in a plugin whose stated uses include creating and testing automations by talking to an n8n instance directly from Claude.